School bus routes for a district come from a Python agent on the Anthropic SDK tool runner with `claude-opus-5-6`. The developer copied the runner's settings from an older project, and now asking it to condense its history doesn't work.

The call is `compact_before_next_turn()`, which sends an on-demand compaction request (Claude API beta `compact-2026-09-04`, which the runner must be created with). Two inherited settings can block it.

The first is `context_management`. The runner leaves that field out of the compaction request, yet it can't compact while the field has a compaction edit. One runner should use one kind of compaction, so the edit has to go.

The second is the task budget. The runner sends it unchanged, and if `output_config.task_budget.remaining` is set, the compaction request returns a 400 error. Leaving `remaining` unset avoids that.